**What Claude Design provides**

A canvas and a set of design tools make up what Claude Design offers. In it, Claude generates designs and iterates on them interactively. Claude Design is meant for frontend design work that happens outside the Claude API, so it is an alternative to steering the look of an interface through system prompts sent in API calls. A getting-started article is available at https://support.claude.com/en/articles/14604416-get-started-with-claude-design.